**Keeping incremental MCP Registry syncs from dropping updates**

Updates can go missing when a sync is retried or when a change falls at a timestamp boundary. An aggregator, meaning a downstream consumer that pulls changes from the MCP Registry (currently in preview) through `updated_since`, guards against this in two steps. First, it lets each sync window overlap slightly with the previous one. Second, it removes duplicate records using two fields together, the server's name and its version. The approach is a small window overlap plus deduplication.